**Does a big job, like having Claude research something and build a deck, eat more of my plan than just asking a question?**

Generally, yes. In the new Claude experience, where Claude Cowork and chat are one, everything you do with Claude counts toward your plan's usage limits. Longer agentic tasks, meaning work Claude carries out through several steps on its own, generally use more than a quick question when they search the web, run code, or create files.

A research job that ends in a slide deck involves searching and file creation, so expect it to use more than a short answer would. The merged experience is available on Pro, Max, and Ultra plans (rolling out in stages) and on Team and Enterprise plans where Chat and Cowork unified is turned on.